Claude Tag issues tokens in a format that differs from the workload authorization grants of Claude Managed Agents, the short-lived JWTs (in beta, by request) that identify an agent and its organization. A Claude Tag token doesn't pass the checks that an authorization server runs on those grants. Accepting Claude Tag tokens takes a separate setup, "Connect an authorization server", described at https://claude.com/docs/claude-tag/admins/federated-access/authorization-server.